A hackathon participant has two hours left and wants to print what people say in a Zoom call to his terminal. He has no time to write a server or manage socket connections by hand.

The minimal example in the SDK Quickstart of the partner-built Zoom plugin (anthropics/knowledge-work-plugins repository) fits his case. It imports the official `@zoom/rtms` SDK, which receives Zoom RTMS media, and registers `rtms.onWebhookEvent`; the SDK starts the webhook server automatically. The handler returns unless the event is an RTMS start event. Otherwise it creates a client, registers a callback and calls `client.join(payload)`, while the SDK handles all WebSocket complexity.

```javascript
import rtms from "@zoom/rtms";

const RTMS_EVENTS = ["meeting.rtms_started", "webinar.rtms_started", "session.rtms_started"];

rtms.onWebhookEvent(({ event, payload }) => {
  if (!RTMS_EVENTS.includes(event)) return;

  const client = new rtms.Client();

  client.onTranscriptData((data, timestamp, metadata) => {
    const text = data.toString('utf8');
    console.log(`${metadata.userName}: ${text}`);
  });

  client.join(payload);
});
```